A workshop facilitator who also codes has three ideas. He wants a voting tool that opens inside a Zoom meeting, a stage-like arrangement of participants' video, and a shared board that updates for everyone at once. He assumes that each idea needs a different toolkit.

According to the `zoom-general` skill of the partner-built Zoom plugin in Anthropic's knowledge-work-plugins repository, all three rely on the `zoom-apps-sdk` skill. In-Meeting Apps, which run inside Zoom meetings, need `zoom-apps-sdk` together with `zoom-oauth`. Immersive Experiences are custom video layouts made with the Layers API, and they list `zoom-apps-sdk` alone. Collaborative Apps provide real-time shared state in meetings and also list only `zoom-apps-sdk`.

His voting tool matches the first use case, the stage matches the second, and the board matches the third. The guides are `use-cases/in-meeting-apps.md`, `use-cases/immersive-experiences.md` and `use-cases/collaborative-apps.md`.